**Decision guide: cloud thread or local thread in a Claude Code project?**

Claude Code projects (public beta on Pro, Max, Ultra, Team, and Enterprise plans) split work into threads. Each thread is a cloud session unless you let Claude run it on your computer as a Remote Control session, meaning a Claude Code session in a folder on that machine. These questions settle the choice.

**Does the task need something only your computer has?** A local database, a device emulator, or an API behind your VPN is the reason to ask for a local thread.

**Must it run your app in the iOS Simulator pane?** A local thread can, as long as Remote Control is turned on from the Claude desktop app on a Mac.

**Whose tools and rules should apply?** A local thread uses that machine's files, tools, MCP servers, and Claude Code settings, hooks and permission rules included, in place of the project's cloud environment. A cloud thread ignores permission rules in the repository's `.claude/settings.json`. It runs in auto mode when available, where most tool calls go ahead unprompted, and you depend on auto mode and your own approvals.

**Does the task depend on project memory?** A local thread begins with the project's instructions, but the project's memory files are not loaded.

**Will the computer stay on?** Local threads run only while the computer is awake with Remote Control turned on. Cloud threads keep going after you close your laptop.

**Are you on Team or Enterprise?** Local threads require Remote Control to be on for the organization, and an Owner is the person who turns it on.

| Need | Choose |
| :- | :- |
| API behind your VPN | Local |
| Your machine's hooks and permission rules | Local |
| Progress while the laptop is closed | Cloud |